The Zoom plugin's React Native Video SDK troubleshooting guide, in anthropics/knowledge-work-plugins, gives a fix for the Metro bundler error that cannot resolve `@zoom/react-native-videosdk`, which arises when the dependency points to a relative local link that fails in a copied project. The guide says to pin and install a published package version, then reinstall node modules and restart Metro. The version it uses as an example is:

```
@zoom/react-native-videosdk@2.4.5
```